`anyOf` is supported in Claude structured outputs schemas and is the replacement for `oneOf`, which returns a 400 error, as does `not`. One placement rule applies: `anyOf` returns a 400 error when it shares a schema object with keywords such as `type` or `properties`. Annotations such as `title` and `description` are fine beside it. Some rules differ on Claude 5.5 and earlier models.

```json
{
  "description": "A name or a numeric ID",
  "anyOf": [{ "type": "string" }, { "type": "integer" }]
}
```